Getting from an API key to a running session in Claude Managed Agents, a beta identified as `managed-agents-2026-04-01`, involves three kinds of request when working over plain HTTP. An environment is made with `POST https://api.anthropic.com/v1/environments`. An agent, which holds the model, system prompt and tools, is made with `POST https://api.anthropic.com/v1/agents`. With both in hand, the developer sends `POST https://api.anthropic.com/v1/sessions` and names them in the body: the agent goes in `agent` and the environment's ID goes in `environment_id`. The agent must exist before the session request is sent.